An emergency management coordinator can have Claude read her Teams conversation with a supervisor, but she cannot get it to search for "generator" across her conversations or read posts in the logistics channel.

Her agency's Microsoft 365 connector for Claude Desktop has `Chat.Read`, which lets Claude list and read the member's chats. The missing permission is `ChannelMessage.Read.All`. It lets Claude search messages in the member's Teams chats and channels and, on Claude Desktop 1.49585.0 or later, read channel messages. An administrator selects it under **Access** on the **Microsoft 365** card of the Claude for Government Config page. It always requires **Grant admin consent** on the Microsoft Entra app registration, whatever the tenant's user-consent policy, and sign-in fails for every member if it is requested before that step is done, so consent should be granted first.